Three balancing figures, known as plugs, close the working capital accounts of a three-statement model. Cash collections are the plug for accounts receivable, where prior AR plus revenue minus collections gives ending AR. Purchases are the plug for inventory, where prior inventory plus purchases minus cost of goods sold gives ending inventory. Those same purchases feed accounts payable, where prior AP plus purchases minus cash payments, the third plug, gives ending AP. Anthropic's 3-statement-model skill in the anthropics/financial-services repository sets out these roll-forwards in its `formulas.md` reference.